A tabletop publisher wants an entire campaign book, near 250,000 tokens, produced in one response. Its pipeline uses Claude Fable 5, whose max output is 128K tokens, and currently stitches halves together with a script.

Longer output exists as a beta on the Message Batches API: with the `output-300k-2026-03-24` beta header, a response can reach 300k tokens. The supported models are Claude Opus 5.5, Claude Opus 5, Claude Sonnet 5.5, Claude Sonnet 5, Claude Haiku 5.5, Claude Opus 4.8, Claude Opus 4.7, Claude Opus 4.6 and Claude Sonnet 4.6.

Claude Fable 5 is absent from that list, so the publisher should not count on the header there. Getting the book in one piece means choosing a listed model, submitting through the Message Batches API instead of the synchronous Messages API, and sending the header.